Four hundred bike shops use a point-of-sale product whose maker gets Claude through your platform. You're about to write a loop that registers each shop as its own identity, and you're unsure which workspace their requests belong in.

Skip the loop. Under the Enterprise Frontier Safeguards (EFS) rules on Claude Platform, a customer who serves Claude to its own customers gets two user profiles. One covers the point-of-sale maker's internal use. The other carries the requests from its customers, the bike shops, which are treated together as one customer without EFS. Send the shops' requests through the workspace without EFS, using that second profile, and record which profile is which so that the two kinds of traffic don't get swapped. If the maker wants EFS for the shops too, onboarding can't provide it, so contact your Anthropic account team to ask.